Months pass between infrastructure releases at a ticketing service for community theaters. When the latest release came due, the plan listed differences nobody expected, because a colleague had edited Claude Platform settings by hand back in the spring.

Changes made outside Terraform are called drift. For resources managed by the Anthropic Terraform provider (`anthropics/anthropic`), catch drift by running two commands on the same schedule, for example as a nightly CI job:

```bash
terraform plan
terraform plan -refresh-only
```

The second command matters because it shows a federation rule that someone enabled in another workspace. It does so only if no `terraform apply` has run since that change. Any plan that the job saves, or keeps as a CI artifact, should be treated as a secret.